**Q: A teammate told me MCP servers can never log to stdout, full stop. Ours runs over HTTP. Do we need to rip out our stdout logging?**

You can keep it. The rule your teammate heard is about STDIO-based Model Context Protocol (MCP) servers, where writing to standard output corrupts the JSON-RPC messages and breaks the server. For an HTTP-based MCP server, logging to standard output is fine, because that output does not interfere with the HTTP responses.

The transport decides which rule applies. If you later run a server over STDIO, the prohibition does hold: in Rust that means no `println!()` or `print!()`, with output going to stderr through `eprintln!` or through a library such as `tracing` or `log` configured to avoid stdout.